**Somebody's usage is filed under a chat tag value starting with `anthropic:unknown`. How do I track down who it was?**

Filter by the text that the row shows, and group by `actor` in place of the tag. The result tells you who to ask for the right value.

That text shows up as a `tags.claude_apps` value, the field for chat and session tags in Usage and Cost Analytics API reports by project and project tag (beta, header `analytics-usage-cost-2026-08-24`). It appears when a member's Claude app sends a value that matches none of the values defined for the tag.